A revenue leader has to justify an AI project for his prospecting team, and his finance partner assumes the only benefit is hours saved. He wonders whether anyone has argued for it on other grounds.

Steve Klementowski, VP of AI at the cybersecurity company Cyera, did so in Anthropic's Cyera case study. Cyera's business development representatives (BDRs) drafted sales outreach in Claude with a skill built from the company's top-performing BDRs. The intros reached Gmail in minutes instead of hours, but Klementowski said speed was only part of the aim: "It's not only a time-saving thing. It's also trying to drive quality improvements." The quality goal followed from how the skill was made. Because it was built from the best performers, it was meant to capture their best work for the drafts that other reps produced.